`claude self-hosted-runner` gained three options in Claude Code 2.1.238. The first governs shutdown:

```bash
claude self-hosted-runner --defer-shutdown-max-min <minutes>
```

On SIGTERM, the runner keeps serving attached sessions, parks what is left after that many minutes, and then exits. The other two, `--proxy-authorization-command` and `--proxy-authorization-file`, are for egress proxies that require a freshly issued `Proxy-Authorization` header on every connection.